A school district's IT coordinator, Marcus, is happy for office staff to give Claude multi-step work, but he wants it to have fewer abilities than it has out of the box. His first idea was to switch off a whole tab with `coworkTabEnabled`.

That key has no effect while Unified Claude is on in Claude Desktop on third-party platforms (3P). With Unified Claude, each message sent from the home screen of a current version starts a task, a conversation in which Claude has more tools than in a chat, such as changing files in attached folders or creating scheduled tasks.

Marcus narrows what Claude can do in a task with settings such as these:

* `disabledBuiltinTools`
* `builtinToolPolicy`
* `allowedWorkspaceFolders`
* `scheduledTasksEnabled`

As one example, adding `"Bash"` to `disabledBuiltinTools` stops Claude from running shell commands, and that entry covers Code sessions too.